**Worked example: two requests and one customer-held EFS bucket**

A platform built on Claude Platform serves a customer who holds their own Amazon S3 bucket for Enterprise Frontier Safeguards (EFS). The platform supplies a system prompt and tool definitions, and adds a short instruction to each user message. The customer sends two requests. Only the second leads to a Safety Case.

**Request A, no Safety Case.** The platform's prompts and instructions in this customer's traffic are stored in the bucket as Sealed Safety Data, which is encrypted and unreadable to the customer's team. No Transcript is delivered for Request A, because the bucket gets Transcripts solely for requests that lead to a Safety Case.

**Request B, with a Safety Case.** The bucket receives a Transcript, a readable copy of prompts and responses. The customer's team can read both the Transcript and the Safety Case, and these reveal part of the platform's text. In the Transcript the team sees the user message with the platform's added instruction, Claude's response, and any tool calls with their results. The system prompt and tool definitions are absent, as MCP server definitions and output schemas would be on Claude Platform.

**What the two requests share.** In both cases the customer holds the bucket and sent the request, so they might infer text that the platform added, the system prompt included. Request A carries that risk although it produced no Safety Case, so the platform should put no secrets in that text.